An engineer on a spreadsheet-formula assistant keeps a wiki table of every Claude feature the app uses, with columns for endpoint and data handling status. He has just added `speed: "fast"` to the app's Claude Opus 5.5 requests on the Claude API so that long explanations finish sooner, and the new row is blank.

The row is for fast mode, which runs the same model at up to 2.5x higher output tokens per second at premium pricing. Under HIPAA readiness he writes Eligible. Under zero data retention (ZDR) he also writes Eligible, noting that restrictions apply to Covered Models. The endpoint column gets the scope that both statuses apply to: `/v1/messages` with `speed: "fast"`. That is the regular Messages API endpoint with the speed parameter set on the request.